**Fixing a broken plugin that syncs from a repository**

A plugin that a Claude Team or Enterprise organization syncs from a repository has no option to revert to an earlier version, so the correction happens in the repository itself. The fixed plugin is pushed to the default branch. An Owner then goes to **Marketplaces** in **Organization settings**, opens the marketplace that the plugin comes from, and selects **Re-sync**, or **Check for updates** when that is the label shown.